**`/` and `/skills` for MCP skills in Claude Code**

Typing `/` at the Claude Code prompt is how you find an MCP skill, meaning a skill supplied by an MCP server. It works in the terminal, in VS Code, and in the Desktop app's Code tab. The `/skills` command is a second way to find them, available in the terminal or VS Code. Once you know the skill you want, either ask Claude to use it or type its name as a command. MCP skills require Claude Code v2.1.331 or later (v2.1.347 for claude.ai connectors).